`/effort` is the Claude Code command that controls the effort level. In version 2.1.94 (April 7, 2026), the default for that level was changed from medium to high. The new default applied to API-key users, to users on Bedrock, Vertex or Foundry, and to Team and Enterprise users.